**Bringing four services up to the latest Anthropic SDK for spans**

A company runs backends in Go, C#, TypeScript and Python, and wants OpenTelemetry spans for Claude calls from all of them. Every codebase has to start on the latest Anthropic SDK, using its own package manager:

```bash
# Go
go get github.com/anthropics/anthropic-sdk-go/v2@latest
# C#
dotnet add package Anthropic
# TypeScript
npm install @anthropic-ai/sdk@latest
# Python
pip install --upgrade anthropic
```

The packages are the Go module `github.com/anthropics/anthropic-sdk-go/v2`, `Anthropic` for C#, `@anthropic-ai/sdk` for TypeScript and `anthropic` for Python.